A developer writing a command-line tool for procurement teams wants to ask one question about a folder of contracts and print progress from the very first event. Her draft sends the question and only then starts listening.

With Claude Managed Agents (beta) and the Python SDK, the order is the reverse: open the session's event stream, send the message inside it, then iterate. Workflow runs, the background executions of programs that the agent writes to run many agents, are followed on this stream.

```python
with client.beta.sessions.events.stream(session_id) as stream:
    client.beta.sessions.events.send(
        session_id,
        events=[{
            "type": "user.message",
            "content": [{
                "type": "text",
                "text": "Which contracts in /contracts have a change-of-control clause?",
            }],
        }],
    )
    for event in stream:
        match event.type:
            case "workflow_run.created":
                print(f"Run started: {event.name}")
            case "session.status_terminated":
                break
```

She adds a `case` for each further `event.type` she needs, such as `session.status_idle`.